A code reviewer at a video streaming company flagged the Python service that vets Claude requests: it read details about whoever sent the request without first asking what kind of sender it was.

The reviewer has a point. In frames from Inference hooks (Claude Enterprise only), `actor` is a union whose variant is named by `type`. Today Anthropic sends only `"user"`, but other kinds may appear, and a future kind promises nothing except that `type` exists. The AI security server must ignore new `actor.type` values and still give a verdict, so user-specific logic belongs behind a check:

```python
is_user = frame["actor"]["type"] == "user"
```

Labels call for the same caution. For a label with an unrecognized `type`, `type` is the one field certain to be present, so the service should read nothing else from it and move on.